**Tying a customer's key to that customer**

In the Claude API (beta), each of your customers can be represented by a user profile, and a key belonging to a customer should be registered against that customer's profile. Once bound, the external key attaches only to Workspaces with the matching user profile. The choice is permanent, so check the ID before sending. The binding is made at creation by passing the profile's ID, for example `uprof_01SDCCSbTxrXDpWc1phhtcfK`, as `user_profile_id` in `POST /v1/organizations/external_keys`.